**The OpenShell policy advisor guide in Anthropic's openshell-policy quickstart**

Anthropic's claude-quickstarts repository includes a quickstart at `managed-agents/self-hosted-sandboxes/openshell-policy`. It is a reference for holding NVIDIA OpenShell sandboxes, which run the tools of Claude Managed Agents sessions, to a signed ceiling on network access. Inside it, the `sandbox/openshell-skills` directory holds two files that together make up NVIDIA OpenShell's policy advisor guide.

These two files are NVIDIA's work, not Anthropic's. They were taken unmodified from OpenShell v0.1.2, where they live under `crates/openshell-supervisor-process/src/skills`. They are Copyright (c) 2025-2026 NVIDIA CORPORATION & AFFILIATES and are distributed under the Apache License 2.0. The license text is in a `LICENSE` file in the same directory, and a `NOTICE` file at the project root also applies.

The quickstart carries its own copy because of a limitation in one OpenShell driver. OpenShell's supervisor is the component that ordinarily installs the guide, placing it at `/etc/openshell/skills/` on its own. Under the OpenShell 0.1.2 docker driver, however, the workload runs non-root with no capabilities and cannot be written to. As a result the supervisor's files never arrive. The quickstart records this problem in its `ISSUES.md`.